**Can someone just give me one complete curl command for listing Managed Agents sessions on Amazon Bedrock?**

This command calls the beta List Sessions (Amazon Bedrock) endpoint with no filters:

```bash
curl https://bedrock.$AWS_REGION.amazonaws.com/anthropic/v1/sessions \
    -H 'anthropic-version: 2026-10-21' \
    -H 'anthropic-beta: managed-agents-2026-04-01' \
    --aws-sigv4 "aws:amz:$AWS_REGION:bedrock" \
    --user "$AWS_ACCESS_KEY_ID:$AWS_SECRET_ACCESS_KEY" \
    -H "x-amz-security-token: $AWS_SESSION_TOKEN"
```

It reads four shell variables, so set them first: `AWS_REGION`, `AWS_ACCESS_KEY_ID`, `AWS_SECRET_ACCESS_KEY` and `AWS_SESSION_TOKEN`. The first two headers give the version and the Managed Agents beta identifier. The last three lines sign the request with AWS Signature Version 4 and attach the session token. A 200 response returns your sessions in a `data` array, newest first, with archived sessions left out by default.